**My Claude Code cloud session talks to GitHub and my MCP connectors without trouble, so the network can't be restricted, right? Yet another host keeps returning 403.**

Working GitHub and connector traffic doesn't show that the network is open. In Claude Code cloud sessions, GitHub operations and MCP connector traffic travel over separate channels, apart from the session's network. Outbound traffic through the session's network is filtered to the cloud environment's allowlist, so GitHub and connectors can keep working while other hosts are blocked.

Check the failing host against the environment's allowlist. A `403` carrying the header `x-deny-reason: host_not_allowed` confirms the block, although not every blocked request's `403` includes that header.